**Q: tfcompat passed on my terraform-provider-anthropic PR, which changes how a resource is imported. Does that mean import still works?**

No, the pass says nothing about import. `tfcompat` runs offline and only has Terraform validate and plan, and it cannot detect anything that calls the API. That list is `Configure`, read, create, update, delete, and import. Two related blind spots are worth knowing. The tool cannot detect changes involving the contents of files that the provider reads, and it cannot detect the behavior of Terraform versions other than the one it ran with. A clean result from this breaking-change check applies only within those limits.